The NIH/FDA clinical trial protocol template in Anthropic's anthropics/healthcare repository asks for a list of planned data standards, formats, terminologies and their versions used to collect, tabulate and analyze study data. For this it refers authors to the FDA Guidance for Industry "Providing Regulatory Submissions in Electronic Format — Standardized Study Data", to the Study Data Technical Conformance Guide, and to the FDA Guidance for Industry "Providing Regulatory Submissions in Electronic Format - Human Pharmaceutical Product Applications and Related Submissions Using the eCTD Specifications". The request is part of Section 10.1.9.1.